**Asking for a Claude effort level on one request**

For `low` effort on a single request through Apple's Foundation Models framework, a Swift app uses the framework's `.light` level. It gets `medium` from `.moderate` and `high` from `.deep`. The levels `xhigh` and `max` are reached by giving the Claude effort name, `"xhigh"` or `"max"`, to `.custom`. None of this is guaranteed, since a model may not take the requested level, and in that case the level is dropped as the hint that it is. The translation is the reasoning-level mapping in `ClaudeForFoundationModels`, Anthropic's beta package.